A developer adding a feature to the Anthropic Ruby SDK wants to switch it on only for certain models, so she starts typing an array of model names to match against. CLAUDE.md in `anthropics/anthropic-sdk-ruby` lists inferring capabilities from model IDs as a common mistake, for two reasons: model-name lists go stale on the next launch, and they rarely cover the Bedrock/Vertex spellings of those names. The guidance offers two alternatives, which are to add an explicit option or to just send the request.

She points out that the gem already contains model tables, and that is true. `Client::MODEL_NONSTREAMING_TOKENS` and `Resources::Messages::MODELS_TO_WARN_WITH_THINKING_ENABLED` are exact-match tables mirrored from the other SDKs, and CLAUDE.md names them as the accepted precedents. For her own feature, she replaces the array with an explicit option.